**Get User (Claude API, beta organization endpoints)**

Get User is the Claude API endpoint that retrieves one member of an organization. It is called with the HTTP method `GET` on the path `/v1/organizations/users/{user_id}`, where `{user_id}` is replaced by the ID of the member in question. The endpoint belongs to the beta organization part of the Claude API. Each call names a single user ID and returns that member's record as a `BetaOrganizationUser` object.

```
GET /v1/organizations/users/{user_id}
```